**Q: I saw something called Rootly in the Claude plugin marketplace. What is it for?**

Rootly is a plugin for incident management, listed in the Claude plugin marketplace at claude.com/marketplace/plugins/rootly. It provides full-lifecycle incident management from your IDE, meaning it spans the work before, during and after an incident. The four areas it covers are deploy safety, incident response, on-call management and retrospectives. Its marketplace listing describes it as a way to prevent incidents before deploy, respond in real time and learn from post-mortems, and states that the plugin is powered by Rootly.